**Where does the value for `ANTHROPIC_AUTH_TOKEN` come from?**

*I want to create a Claude Managed Agents session with cURL, with the request reading an access token from `ANTHROPIC_AUTH_TOKEN`. I have no such token. How do I get one?*

You obtain it through Workload Identity Federation, which lets your workload trade its own identity token for an access token that the Claude API accepts. It takes two steps:

1. Set up Workload Identity Federation, keeping the default scope, `workspace:developer`.
2. Exchange your workload's identity token for an access token.

Put the resulting access token in `ANTHROPIC_AUTH_TOKEN`. Limit that variable to the shell where the cURL request runs, since it takes precedence over your federation settings. Managed Agents is a beta feature, and its beta header is `managed-agents-2026-04-01`.